**What the Docusign plugin says it does**

The Docusign plugin, according to its Claude marketplace listing, simplifies contract management with intelligent automation powered by Docusign. The listing also says that the plugin reaches further than simple execution, with the aim of making complex agreement workflows effortless. These statements are the listing's own description of the plugin, which a user adds with the "Add to Claude" button.